A Python developer at a hotel booking service has an agent and a cloud environment ready, and the team's how-to folders are already committed to GitHub. He needs the agent to see them when it starts work.

With Claude Managed Agents (beta), he creates a session that mounts the repository. The folders load as repository skills, provided each sits at `.claude/skills/<skill-name>/SKILL.md` in the repository root.

```python
session = client.beta.sessions.create(
    agent=agent.id,
    environment_id=environment.id,
    resources=[
        {
            "type": "github_repository",
            "url": "https://github.com/org/repo",
            "mount_path": "/workspace/repo",
            "authorization_token": "ghp_your_github_token",
        },
    ],
)
```

Here `client` is an `anthropic.Anthropic()` instance, while `agent` and `environment` are his existing objects. The `github_repository` entry in `resources` does the mounting, and the skills directory is scanned at session start. Discovery runs in cloud sandboxes and needs the agent's `read` tool, which is on by default.